For Loom, the tool available by name to Claude is `getLoomVideo`, and a separate tool is called just `search`. For Atlassian's Teamwork Graph there are three: two whose names begin with "get", `getTeamworkGraphContext` and `getTeamworkGraphObject`, and one beginning with "add", `addTeamworkGraphContext`. These five tools are part of the list published for the Atlassian connector in the Claude marketplace.